An IT administrator at a growing diagnostics company has been asked to replace scattered personal AI subscriptions with one account, one invoice and one login. She needs to see what separates the two organizational tiers.

On Anthropic's Claude for Life Science Teams page, the Claude Team plan includes life sciences plugins and skills, file creation (docs, slides, spreadsheets and PDFs), single sign-on (SSO), central billing and administration, Claude Code, and life sciences guides and docs. That covers her login and invoice goals. Enterprise, meant for businesses operating at scale, has everything in Team plus more usage, HIPAA-ready infrastructure at added cost, an enhanced context window, a Compliance API for observability and monitoring, SSO with domain capture, and custom data retention controls. Usage limits apply.